The newsletter tool at a natural history museum sends mail as `Museum Systems <systems@example.com>`. A developer who maintains the museum's exhibit-cataloguing agents copies that line, assuming it will also work as the sender of automated warnings.

Only part of it fits. On a self-hosted Claude Managed Agents server, the sender of risk detection emails, which report new high-risk sessions and paused agents, is `mail.from` (environment variable `CMA_MAIL__FROM`). The value can't include a display name, which is the readable label in front of the angle brackets. He keeps the bare address and drops `Museum Systems`:

```yaml
mail:
  host: smtp.example.com
  from: systems@example.com
  recipients:
    - alerts@example.com
```

Omitting the sender doesn't work either. `mail.from` is required and has no default, so a server with other `mail` settings such as `host` doesn't start without it. On Docker Compose and Kubernetes, it goes in the settings file.